**Q: Which object in the Zoom Video SDK for Web do I use to get into and out of a session, and where do event listeners go?**

Both jobs belong to `VideoClient`, the singleton that `ZoomVideo.createClient()` returns. The Zoom plugin's navigation guide lists three session lifecycle methods on it: `init(language, assets, options)`, `join(topic, token, name, pass)` and `leave(end?)`, where `end` is optional. All three return `ExecutedResult`. For events, `on(event, callback)` subscribes and `off(event, callback)` unsubscribes, and both of those return `void`.

```js
const client = ZoomVideo.createClient();
client.init(language, assets, options);
client.on(event, callback);
client.join(topic, token, name, pass);
```